**Q: Claude replies in Slack with "Claude isn't available for organizations with restricted compliance settings." I'm an Owner, so surely there's a toggle I can flip to allow it?**

No setting lifts this restriction. The message means the Claude organization paired with your Slack workspace has a restricted compliance configuration, such as Zero Data Retention (ZDR), and Claude Tag can't run under it. The same cause can also produce the wording "Claude in Slack is not available for your organization". For either message, contact your account team.